**If I split traffic between Claude Opus 5.6 and Claude Opus 5.5, do I get double the rate limit?**

No. Claude API limits for requests, input tokens, and output tokens per minute (RPM, ITPM, OTPM) are assigned to groups, and models in one group share them, along with any limit increase or workspace rate limit. The shared groups are:

- Claude Fable 5.1 and Fable 5
- Claude Opus 5.6 and Opus 5.5
- Claude Sonnet 5.6 and Sonnet 5.5
- Claude Opus 4.x: Opus 4.8, 4.7, 4.6, and 4.5 (Opus 4.5 is deprecated on the Claude API)

Claude Fable 5.2, Opus 5, Sonnet 5, Sonnet 4.6, Haiku 5.5, and Haiku 4.5 each have limits of their own.